Claude's thinking feature, which lets the model reason before replying, holds two data handling statuses on Claude Platform. For zero data retention it is Eligible, with restrictions that apply to Covered Models. For HIPAA it is also Eligible, except that thinking titles (short status lines shown while Claude thinks) are excluded. Both statuses apply to one endpoint, `/v1/messages` when it is called with `thinking`.